Two counters show how far document review has gone in an internal investigation: one for documents reviewed and one for documents surfaced, meaning those that met the skill's pull criteria. Each begins at zero when the matter opens.

```yaml
total_reviewed: 0
total_surfaced: 0
```

They share a file with the work-product header, the matter name, a `last_updated` ISO date and an initially empty `documents` list. That file is `documents-reviewed.yaml`, which Claude creates under the internal-investigation skill of the employment-legal plugin, published in Anthropic's claude-for-legal repository.